Before pointing batch jobs at Claude Opus 5.6, scan them for any `max_tokens` value (Java and PHP: `maxTokens`; C# and Go: `MaxTokens`) over 128,000 and lower it. A value of 128,000 or less is what batch requests to this model should use, and anything higher, such as 250,000, returns an error. Adding a beta header is no workaround: the error still occurs on Claude Opus 5.6 when the request includes `output-300k-2026-03-24`.